**Asking a question over indexed documents with LlamaIndex and Claude**

The final stage of a retrieval-augmented generation (RAG) pipeline is posing a question and reading an answer based on the indexed text. The Claude Cookbook's Python notebook "RAG pipeline with LlamaIndex" (published March 1, 2024, with Claude Opus 5.5 set as the LLM) tests this on a Paul Graham essay, and the answer shown names writing and programming as the author's two main activities outside school before college:

```python
response = query_engine.query("What did author do growing up?")
print(response)
```

Here `query_engine` is the engine created from the vector index, and the method used is `query`.